Reviewing a pull request for a veterinary appointment assistant, a senior engineer notices that the code checking notifications from Claude Managed Agents never mentions a secret. He wonders how it can verify anything:

```python
import anthropic

client = anthropic.Anthropic()

event = client.beta.webhooks.unwrap(
    request.get_data(as_text=True),
    headers=dict(request.headers),
)
```

The Python code, in which `request` is Flask's request object, is correct. For Managed Agents webhooks, `client.beta.webhooks.unwrap()` reads the signing secret from the `ANTHROPIC_WEBHOOK_SIGNING_KEY` environment variable, so a plain `anthropic.Anthropic()` client picks it up from the environment.

What the reviewer should confirm is the deployment: the process that serves the route needs that exact variable set to the endpoint's secret. The value starts with `whsec_` and is shown only once, when the endpoint is created in the Console under Manage -> Webhooks.